**`$.theme.set` and `$.theme.clear()` can remove theme sound**

A later `$.theme.set` call without `sound`, or a `$.theme.clear()` call, from any Claude Code mod in the session removes the theme sound in the Claude Desktop app's Code tab. The speaker button goes away with it, unless the app is showing the button for a `$.audio.play` clip. In your own mod, send `sound` together with the rest of the theme in one call, and turn off other mods that set a theme. Theme sound requires v2.1.329 or later.

```javascript
const look = { overrideColorScheme: 'dark' }
await $.theme.set({ ...look, sound })
```